**Three Approval Points in the MyChatBot Connector, Compared**

With the MyChatBot connector, a business builds and runs its MyChatBot AI sales agent by writing plain English in a Claude chat, with no dashboard to open. MyChatBot's listing in the Claude marketplace describes three moments at which the user sees a proposal and approves it before it takes effect.

| Moment | What the user is shown | What waits for approval |
|---|---|---|
| Creating the agent | One card, after Claude drafts the agent | Nothing is created until the user says so |
| Reaching out to customers | A preview of exactly who will be reached | Nothing sends until the user approves |
| Changing the agent's instructions | A before/after card | The user approves every change before a customer sees it |

The first approval belongs to setup. The user points Claude at the business's website, and Claude drafts the agent's name, greeting and way of selling.

The second concerns messages that the business starts. The connector can send a single customer a message on that customer's channel, or it can launch an outreach campaign to a whole audience. What the user reviews here is the set of recipients.

The third applies when an existing agent is being improved. In addition to the before/after card, the connector offers a private test chat in which the user can rehearse changes.